`/sales:call-summary` is a Claude command that works on a call transcript from Gong or Fireflies.

```
/sales:call-summary
```

It turns the transcript into the follow-up email, next steps, and structured CRM fields: use case, competition, decision process, and risks. According to Anthropic's Claude for sales page, reps review and send the output, and the CRM record stays current.